**To block a risky file deletion in our self-hosted sandbox, I plan to interrupt the agent so the pending call gets closed. Good enough?**

Not in a self-hosted sandbox. In Claude Managed Agents (beta) with async tools, an interrupt does end scripts, and the server closes their open calls by writing results with `is_error` set to `true`. Your worker can nevertheless still execute a call that the server has closed, for example when it next claims the session. The error result in the event stream is no guarantee that the deletion won't happen. Whatever caused the close, don't depend on a closed call to prevent an action in a self-hosted sandbox.